**Q: Will talking to Claude work in a crowded café?**

It can, but change the listening mode first. Claude voice mode (beta) has two ways to listen. The default, hands-free mode, listens continuously and responds at natural pauses in your speech. It works best in a quiet space where Claude can detect only one voice, which a busy café is not.

For noisy or crowded places, switch to push-to-talk mode. You hold a button while you speak and release it when you finish, so you control when Claude is listening. That makes it more reliable on busy streets, in packed rooms, or when other people are talking nearby.